The Zoom Team Chat API is the user-type integration for Zoom Team Chat. Messages sent through it appear as sent by a real authenticated user. It requires User OAuth with the `authorization_code` flow, and its endpoint family is `/v2/chat/users/...`. These details are given by the `build-zoom-team-chat-app` skill in the partner-built Zoom plugin of Anthropic's knowledge-work-plugins repository, which sets it apart from the bot-type Chatbot API.